Running, paused and ended are the states that a Claude Managed Agents (beta) session reports for a workflow run when its agent has dynamic workflows turned on. Reporting has gaps after an interrupt, when either a pause or a resume might go unannounced. A pause, such as one at the session's budget, otherwise produces `workflow_run.status_idle`, and a running run is reported by `workflow_run.status_running`. How the run finished is in the `type` of `result` (C#, Go: `Type`, `Result`) on `workflow_run.status_ended`. All three events name the run by `workflow_run_id`.